**Am I right that Claude Code's sec-default mod can only skip, refuse or pass an event?**

Yes, outside a stop, which is the state in which the engine reports that a mod the organization requires has stopped running. The rest of the time sec-default has three moves and nothing else:

- **Continue past the user tier**, where a person's installed plugins sit, with `next.to(e, "append")`.
- **Refuse a user-tier caller or module by name**: a `deny` when `next.origin.tier` is `user`, or `{ refuse }` when a module's pinned `e.tier` is `user`.
- **Pass** the event along with `next(e)`.

Here `e` is the event and `next` is the third argument of a mod's hook function, `($, e, next)`.